`url_not_allowed` is what the Claude API's web fetch tool returns for a URL that appears to contain a credential, such as an API key or a password. There is one exception: the credential also appears in the system prompt or in the text of a user message. An appearance limited to a tool result doesn't satisfy the check. Including the URL in a user message makes it fetchable.